**An engineer at our customer asked what they can do about 402 `linked_organization_spend_limit_reached`. Where should I point them?**

First, to a colleague with the Admin or Billing role in their Claude organization, unless they hold one of those roles themselves. In Claude Platform OAuth linked billing (beta), where their organization pays for your app's requests, that person has three things to review in the Claude Console:

1. The spend cap for your app, which they can set or raise on your app's page at platform.claude.com/keys/linked-platforms.
2. The organization's monthly spend limit, which they can raise at platform.claude.com/spending/spend-limits.
3. The credit balance, which they can top up at platform.claude.com/spending/billing.

The Claude API response doesn't identify which of the three caused the refusal, so ask for all of them to be checked.